Seven patterns for making computer-use agents more reliable and cost-effective are shown together in one project: trajectory recording, a sandboxed shell, batched tool calls, server-side compaction, prompt caching, correct image sizing and pruning, and explicit tool definitions. Anthropic's guide at claude.com/blog/best-practices-for-computer-and-browser-use-with-claude is its written companion. The project is Computer Use Best Practices, one of the Claude Quickstarts in the GitHub repository anthropics/claude-quickstarts.